Caterers plan whole seasons of menus in one chat with a kitchen-operations assistant. Its Python backend needs a single call that condenses old turns automatically and keeps the long house guidelines cached when that happens.

Threshold compaction on the Claude Messages API handles the condensing. It is a beta, so the Python SDK call goes through `client.beta.messages.create` with `betas`. Sending `system` as a list of text blocks allows a `cache_control` breakpoint at its end, which caches it separately from the conversation.

```python
client = anthropic.Anthropic()
messages = [{"role": "user", "content": "Draft a spring buffet menu"}]
response = client.beta.messages.create(
    betas=["compact-2026-01-12"],
    model="claude-opus-5-6",
    max_tokens=16000,
    system=[
        {
            "type": "text",
            "text": "You are a kitchen-operations assistant...",
            "cache_control": {"type": "ephemeral"},
        }
    ],
    messages=messages,
    context_management={"edits": [{"type": "compact_20260112"}]},
)
```

With no `trigger` given, compaction starts at 150,000 input tokens. When it occurs, only the summary is written as a new cache entry.